Shoppers on a furniture store's site sometimes see `<thinking>` tags in the middle of the assistant's answers. The assistant runs on Claude Opus 5 with thinking disabled. The developer's response was to add "Do not think or reason" and "Never print thinking tags" to the system prompt.

With thinking disabled, Claude Opus 5 can emit `<thinking>` tags or other internal XML tags into its visible response. A rule telling the model not to think or not to reason increases this leakage, so the first line should be removed. The second line calls out thinking tags by name, which is less effective than a general rule. This sentence replaces it:

```text
Do not include internal or system XML tags in your response.
```

If the store can re-enable thinking, doing so and lowering effort to control cost is the primary mitigation.